**Q: Do `pip` and `curl` commands in Claude's tasks use our proxy? Our fleet mixes Linux, macOS and Windows.**

It depends on the platform. In Claude Desktop on 3P, the commands of a task (`curl`, `pip`, `npm`, `git` and the like) run in the sandboxed shell, an isolated environment with its own proxy behavior.

- **Linux:** the commands connect directly.
- **macOS and Windows:** the commands can follow a proxy, but they follow a PAC (proxy auto-configuration) script only while the sandbox has its copy of that script.

On all three platforms, the `allowedEgressHosts` setting still applies inside the sandbox, and it sits in front of any proxy. Running on Linux takes the proxy out of the path, but it doesn't take `allowedEgressHosts` out.